**Q: Before I start Anthropic's Agent SDK workshop, roughly how much API spend am I looking at, and can I watch it as I go?**

Very little for the guided part. At default settings, the four-stage guided demo runs under $0.10 with Sonnet (the workshop's default model is `claude-sonnet-4-6`) and maybe $0.30–0.50 with Opus (the workshop lists `claude-opus-4-6`). These are rough figures. You can follow the spend because the cost is printed after each turn in this form:

```
[done — 3 turn(s), $0.0234]
```

Breakout iteration depends on how much you run, so budget a dollar or two for an active session of this Python workshop.